During a team handover, Amara inherits an entry called `ci-deploy-bot` in her company's Claude organization. Nobody on staff has that name, and she wants to know what it is and where its access is defined.

The entry is a service account in the Claude API: a named non-human identity within the caller's organization. It is a pure identity, consisting of a name plus an organization. Authorization is not held by the service account itself. It lives on whatever references the account, namely federation rules. To understand what `ci-deploy-bot` is authorized to do, Amara looks at the federation rules that point to it.

The record itself can be edited in limited ways. The Update Service Account endpoint, `POST /v1/organizations/service_accounts/{service_account_id}`, changes only `description` and `organization_role`, and needs an `org:admin` OAuth access token.